A pottery studio's glaze assistant stores its replies as separate chat bubbles, so one answer often becomes two rows in the database. When the developer rebuilds the history for the next request, two assistant entries sit side by side, and she expects the call to be refused.

The Claude Messages API accepts this. Two `assistant` messages in a row, or two `user` messages in a row, are no error; the API combines consecutive same-role messages into one turn. The rows can be sent as stored, provided that the first message is `user`. This list, written for the Anthropic Python SDK, is valid:

```python
messages = [
    {"role": "user", "content": "Why did my glaze crawl?"},
    {"role": "assistant", "content": "Dust on the pot is one cause."},
    {"role": "assistant", "content": "A thick coat is another."},
    {"role": "user", "content": "How thin should it be?"},
]
```